To keep a Slack pilot of Claude Tag both paid for and capped, an admin handles money before and after launch. Beforehand comes the purchase of usage credits during setup, though some organizations never see that step and instead choose a monthly limit when they launch. Afterward the pilot channel gets its own limit, along with an organization-wide spend limit if launch didn't establish one. Those post-launch limits are set on the Usage page, not on the Claude Tag settings page.